Editing only the bearer token of a vault credential goes unnoticed by Terraform, because the write-only `token_wo` value is never stored and a new value cannot be detected. To deliver the new token, the Anthropic Terraform provider relies on a companion number that is altered alongside it, for example from 1 to 2. That alteration sends the configured `token_wo` to the API as an in-place update, while the number never reaches the API. This companion is `auth.static_bearer.token_wo_version` on `anthropic_beta_vault_credential`.